**Timing question. We're retiring Alice's vault in Claude Managed Agents, but she has a session mid-task and another queued for later. What happens to each if I archive right now?**

The two sessions get different outcomes. The one already running continues; archiving a vault (`POST /v1/vaults/{id}/archive`) does not stop it. The queued one has not been created yet, so it counts as a future session, and it fails if it still passes the archived vault's ID in `vault_ids`. Before that job fires, drop the old ID or point it at an active vault. One caution about the running session: archiving purges the vault's secrets, and credentials are re-resolved periodically, so the archival takes effect there without a restart. Vaults are in beta.